**Using AWS credentials to view telemetry destinations**

Organizations on Claude Platform on AWS list their telemetry destinations with AWS credentials: an access key ID, a secret access key and a session token. curl signs the request with SigV4 for the service name `aws-external-anthropic`, and the workspace ID from `$ANTHROPIC_AWS_WORKSPACE_ID` goes in its own header.

```bash
curl https://aws-external-anthropic.$AWS_REGION.api.aws/v1/organizations/telemetry_destinations \
    -H 'anthropic-version: 2026-10-21' \
    --aws-sigv4 "aws:amz:$AWS_REGION:aws-external-anthropic" \
    --user "$AWS_ACCESS_KEY_ID:$AWS_SECRET_ACCESS_KEY" \
    -H "x-amz-security-token: $AWS_SESSION_TOKEN" \
    -H "anthropic-workspace-id: $ANTHROPIC_AWS_WORKSPACE_ID"
```

The command is the AWS form of the beta List Telemetry Destinations endpoint.